Inscribe, at the time of Anthropic's case study, planned to expand its suite of AI Risk Agents, the Claude-powered tools it offers to banks and fintechs. The expansion was meant to automate and improve fraud, credit, and compliance workflows. CTO Conor Burke stated the goal behind it: "We're driving towards mass adoption of AI in financial services, helping the industry achieve the full potential of digital transformation."